The `morning-plant-pulse` skill, part of the Claude for Manufacturing plugin, includes priced losses in the morning production report it builds overnight. One input to that pricing is the downtime cost-per-hour. If that figure is not available, the skill directs Claude to price scrap only and to say plainly that downtime is unpriced. The plugin is a reference implementation from Anthropic and is not actively maintained.